Access Transparency has two gaps that Claude API customers should know about. First, on Claude Platform (the Claude API), the feature has no record for data in customer-owned storage. Second, when it is on for only some of an organization's workspaces, the other workspaces get no records. In either case the Compliance API Activity Feed carries no `anthropic_access` activity, the event that marks a human view by an Anthropic employee.